# Specification: lint rules for migrated Managed Agents configurations

This linter reads a pair of configurations for a Claude Managed Agents (beta) agent: the old `multiagent` block of type `coordinator` and the proposed block of type `multiagent_20261001`. It runs before anything is sent to the API.

**L1: every worker is carried over.** Each non-advisor entry of the old `agents` list must appear in `subagents.predefined_agents`. The entry forms are identical in both types, so the comparison is direct.

**L2: the advisor has its own member.** An advisor is a model that the agent consults mid-turn. An old advisor entry must show up as `advisor: {"type": "enabled", "model": ...}` and must not be placed in the roster.

**L3: advisor-only agents stay solo.** If the old list held the advisor and nothing else, require `subagents` and `workflows` both to be `{"type": "disabled"}`. That agent does its own work. Rules L4 and L5 are skipped for it.

**L4: no new delegates.** The old type limited delegation to listed agents. Require `subagents.inline_agents: {"type": "disabled"}`, which stops the agent from delegating to agents it defines itself.

**L5: the limit extends to workflow runs.** Dynamic workflows run many agents in the background and do not use the roster. When they are on, require `workflows.inline_agents: {"type": "disabled"}` and the same agents in `workflows.predefined_agents`.

**L6: pins agree.** Collect `model.inference_geo` from the coordinator and every roster member. Pass when all values are equal or all are unset. Anything else would be a 400 validation error at save time.

**L7: platform guard.** Fail the whole migration when the target is Amazon Bedrock, where `multiagent` takes only the `coordinator` type and advisor models are not available.